Honk is the tool into which Spotify consolidated its many iterations and internal hacks for making code changes with large language models. Niklas Gustavsson, Spotify's Chief Architect and VP of Engineering, said the work leading up to it improved through two techniques: applying LLMs as a judge to make sure the output was as intended, and decomposing the problem in various ways. He described the original Honk as "a very different beast" that was not on top of Claude and consisted more of homegrown pieces.